`session.ID` and `session.Status` are fields on the object that `client.Beta.Sessions.New` returns in the Anthropic Go SDK after it creates a Claude Managed Agents session. `ID` identifies the session and `Status` reports its status. Both can be read once the call's `err` has been checked, for example to print them with `%s` verbs.

```go
session, err := client.Beta.Sessions.New(ctx, params) // params is anthropic.BetaSessionNewParams
if err != nil {
    panic(err)
}
fmt.Printf("Session ID: %s, status: %s\n", session.ID, session.Status)
```